**Citations and zero data retention**

*Does Claude's citations feature qualify for ZDR? Any catch?*

It qualifies, with one condition. Citations, the Claude API feature that returns the exact passages from your documents that support each claim in a response, are eligible for zero data retention (ZDR). The condition is that restrictions apply to Covered Models. Citations being available on every model therefore doesn't mean that ZDR is unrestricted on every model. If you intend to use citations under ZDR, check whether your chosen model is a Covered Model and what restrictions come with that. The endpoint that this eligibility applies to is `/v1/messages`.